**Tax Season Organizer: disclaimer and no filing**

The `tax-season-organizer` skill in Anthropic's small-business plugin tells Claude to open every deliverable with the line "Prepared for review by your accountant — not tax advice." That line goes in the document header, not just in the chat. The skill also tells Claude not to file anything. Its output, whether a quarterly estimated tax summary or a year-end 1099 package, is prep material for an accountant, and filing is out of scope.